An appliance-warranty chat shows a small label and icon beside each attachment in an old conversation. To fill in that label, the backend scans the entire list of stored files until it finds the matching ID.

A direct lookup exists. The Claude Platform Files API holds metadata for every stored file, and the Python SDK method that fetches it for one file is named `retrieve_metadata`:

```python
file_info = client.files.retrieve_metadata("file_011CNha8iCJcU1wXNR6q4V8w")
print(f"Filename: {file_info.filename}")
print(f"MIME type: {file_info.mime_type}")
```

The `filename` attribute supplies the label. The `mime_type` attribute holds the MIME type, the string that names the file's format, so the chat can choose a picture icon or a document icon from it.

Call it on `client.files` with no beta header, using SDK 0.124.0 or later. Amazon Bedrock and Google Vertex AI don't have the Files API.